`content_block_start` is the first of three events that describe a content block (a unit of output such as text or a `tool_use` call) in a streamed Claude Messages API response. It fires when the block begins. `content_block_delta` follows for each token or chunk of incremental content, and `content_block_stop` fires when the block is finished. In raw Server-Sent Events, a text block containing "Hello" looks like this:

```
event: content_block_start
data: {"type":"content_block_start","index":0,"content_block":{"type":"text","text":""}}

event: content_block_delta
data: {"type":"content_block_delta","index":0,"delta":{"type":"text_delta","text":"Hello"}}

event: content_block_stop
data: {"type":"content_block_stop","index":0}
```